**Production rollout of Claude Desktop for Claude for Government. Will staff need local admin rights to install it?**

They won't, if you deploy to your fleet, which is the option meant for a production rollout. Your device management system, for example Intune, Configuration Manager or Jamf, installs Claude Desktop with elevated rights. The same system pushes the bootstrap address, the setting that tells the app where to reach Claude for Government, as a configuration profile. Because the management system handles the install, end users need no administrator rights to install the app. On these managed devices the configuration profile also hides the claude.ai sign-in option. For a pilot or a small group of devices, an administrator can instead configure machines one at a time.